A migration tool for a bookkeeping startup has to look at several things together: a Python script, a spreadsheet export, a settings file and the team's notes. Its developer has been pasting all of them into one long prompt.

Claude Managed Agents (beta) lets these arrive as real files in the session's sandbox. The agent can work with source code (`.py`, `.js`, `.ts`, `.go`, `.rs` and others), data files (`.csv`, `.json`, `.xml`, `.yaml`) and documents (`.txt`, `.md`). After uploading each one through the Files API, the developer builds the `resources` array that is passed when the session is created, here in Python:

```python
resources = [
    {"type": "file", "file_id": "file_abc123", "mount_path": "/ledger.csv"},
    {"type": "file", "file_id": "file_def456", "mount_path": "/settings.yaml"},
    {"type": "file", "file_id": "file_ghi789", "mount_path": "/migrate.py"},
    {"type": "file", "file_id": "file_jkl012", "mount_path": "/notes.md"},
]
```

A session supports at most 500 files.